**Stored-as-provided credentials in a vault**

The vault in Claude Managed Agents (beta), which is the platform's credential store, keeps each credential exactly as it was submitted and runs no validation at that point. Validation effectively happens at session runtime, when the secret is put to use. A wrong or malformed value then produces an authentication error or a downstream error. That error is emitted, and the session is not blocked from continuing. This behavior is the same for all credential types, including MCP credentials and environment-variable credentials.